Two years ago, a team lead at a publishing startup wrote up the choice to build an in-house search feature. The choice turned out badly, the team bought a product instead, and she wonders whether to delete the old five-page write-up.

Anthropic's product-management plugin includes a stakeholder-update skill with advice on these write-ups, which it calls Architecture Decision Records (ADRs). It says that it is okay to document decisions that were wrong in hindsight: she can keep the record and add a "superseded by" link to the newer one. The skill's ADR template has a status line for this:

```
## Status
[Proposed / Accepted / Deprecated / Superseded by ADR-XXX]
```

When she writes the replacement record, the skill's advice is to keep it short: "One page is better than five."